**How to divide study and submission work between Claude Cowork and Claude for Microsoft 365**

Most life sciences organizations deploy more than one Claude product, according to Anthropic's Claude Science product guide. The guide presents Claude Science as the surface built for scientists and assigns the surrounding document, software and enterprise work to other products. These steps apply its recommendations to clinical and regulatory documents.

1. **Check the scope.** Decide whether the job spans folders and apps, or whether it is in-place drafting and review within the Microsoft suite.

2. **Send cross-folder work to Claude Cowork.** This desktop application runs in the Claude desktop app and carries out multi-step document projects over local files and connected systems, including Benchling, Veeva, Microsoft 365 and PubMed. It chiefly serves medical writing, clinical operations, regulatory and medical affairs teams.

3. **State the task at study or submission level.** The guide's sample request, about serious adverse event (SAE) narratives, reads: "Review the SAE narratives in this folder against the protocol and flag any that meet expedited reporting criteria." Its other examples are going through all site monitoring reports in a study folder, reconciling a trial master file (TMF) section, and drafting a clinical study report (CSR) section from a folder of tables, listings and figures (TLFs).

4. **Do in-place edits with Claude for Microsoft 365.** The guide lists it as best for drafting, redlining and review by medical writing, regulatory and clinical operations staff. Its example has a regulatory writer marking up a Module 2 summary in tracked changes, then converting the gap analysis to a slide, all without leaving the app.